A program manager at a pharmaceutical company watches a study wrap up in the lab. What remains is a stack of protocols, reports and submission documents, and she asks whether the tool the scientists used for analysis also writes these, and who checks the drafts.

Anthropic's Claude Science product guide draws a line here. Claude Science covers discovery and planning, analysis, and polishing results for publication. Once results leave the lab, the guide says, the surrounding Claude surfaces pick up the document load. It names two for this adjacent document and regulatory work: Cowork and Microsoft 365.

The guide attaches a condition to the handoff: qualified human review takes place before anything enters a regulated record. The drafting moves to Cowork or Microsoft 365, and a qualified person reviews each draft before it enters such a record.